**Q: Older code I inherited sets `maxThinkingTokens`. Is that still how you control reasoning in the TypeScript Agent SDK, and is reasoning off if I set nothing?**

`maxThinkingTokens` is deprecated, and its replacement is the `thinking` option. That option takes a `ThinkingConfig` and controls Claude's thinking, or reasoning, behavior.

Leaving it out doesn't mean "off" on models that support adaptive thinking: for supported models, the default is `{ type: 'adaptive' }`. You can also write that value explicitly:

```typescript
import { query } from "@anthropic-ai/claude-agent-sdk";

const result = query({
  prompt: "Analyze this code",
  options: { thinking: { type: "adaptive" } },
});
```

The adaptive default is tied to supported models, so don't assume that it applies to every model you might select.